Suppose a program keeps failing under Claude Code's Bash sandbox, the feature that restricts where Claude's shell commands write and connect, even after you allowed its folders and hosts. You can run its command outside the sandbox instead. The cost is that no sandbox limits apply, and approval is left to your permission rules and permission mode, so you may see no prompt. To accept that trade, put a narrow pattern for the command in `~/.claude/settings.json` under `sandbox.excludedCommands`:

```json
{"sandbox": {"excludedCommands": ["docker compose *"]}}
```